"Why didn't my plugin update last night?" asks a developer whose plugin is listed in a community marketplace. The maintainer, Hana, has to find the answer.

The marketplace refreshes its pinned commits with `bump-plugin-shas`, a GitHub composite action in `anthropics/claude-plugins-community`. Hana looks at its `skipped` output, which is a JSON array of objects in this shape:

```
{name, reason}
```

She finds the object whose `name` matches the plugin and reads its `reason`. One case recorded there concerns entries flagged `releases-only` in the `tracking-config` file, which follow the latest published GitHub release instead of HEAD. When such an entry has no published release (HTTP 404), the action holds the pin quietly and records it in `skipped`. A private or renamed upstream returns a masked 404 that is indistinguishable from having no releases, so it is held quietly as well.